**Q: We export traces from self-hosted Claude Managed Agents, and one of our MCP servers is strict about headers it doesn't recognize. Going from 0.18.0 to 0.20.0, is anything new going to show up?**

One header is new: `tracestate`. With trace export on, the 0.20.0 server passes a caller's `tracestate` header onward together with `traceparent`, which is a change from 0.18.0.

Add `tracestate` to the headers that your strict MCP server accepts. The same goes for a model gateway, if you route model calls through one that rejects unknown headers. Every MCP server or gateway with that kind of policy needs the allowance. The behavior is tied to exporting traces, which is why your deployment is affected.